**Should every URL in split metadata move to the tunnel hostname?**

*My plan for our Claude Enterprise MCP tunnel was a find-and-replace in the authorization server's metadata, swapping our internal host for the tunnel one everywhere. Good enough?*

That would break things, since a tunnel hostname accepts connections only from Claude. In split metadata, each hostname follows whoever calls the URL:

- **Claude** gets the route's tunnel hostname. That covers `issuer`, the token and registration endpoints, and any revocation or userinfo endpoint.
- **Browsers** load `authorization_endpoint`, so give it a hostname that they can reach.
- **The MCP server** uses `jwks_uri` and any introspection endpoint, so leave those on a hostname that it can reach.